Two hundred entries is the limit for the hosts that a Claude for Government administrator can permit tools in Claude Desktop and Claude Code to reach, and every hostname inserted by **Add package registries** uses one of them. Each entry is a hostname or a wildcard pattern like `*.example.com`, never an IP address or port. Matching looks at the name itself rather than the address it resolves to. These rules describe the **Allowed network hosts** list.